Shell commands that work in a developer's iMac terminal, where Homebrew installed a recent Bash, behave differently when the agent behind her knitting-pattern app runs them on the same machine. Creating `/workspace` also failed.

Both symptoms come from hosting the `ant` worker for a Claude Managed Agents self-hosted sandbox (beta) on macOS. The worker's bash tool runs the system Bash 3.2 at `/bin/bash`, regardless of a newer Homebrew Bash. The root volume is read-only, so `mkdir` can't create `/workspace`; a directory in her home folder takes its place:

```bash
mkdir -p ~/workspace
ant beta:worker poll --workdir ~/workspace
```

If the agent uses skills, she adds that directory's full path, which `echo ~/workspace` prints, to the agent's system prompt. Using memory stores requires preparing the macOS host first.